Support staff at a museum network see one label, "bad request", on their status page for problems that need quite different fixes. The developer behind the page keyed the labels on HTTP status and `error.type` from Claude Platform's Compliance API, which is right for most errors. A few responses share both values, though. The errors for a disabled Compliance API and for an unrestricted key are both 400s of type `invalid_request_error`. To separate such cases, read `error.details.error_code` when the response carries it, and compare the message only when it does not. The unrestricted key error carries `api_key_not_restricted_to_organization`. In Python, where `body` is the parsed JSON error:

```python
error = body["error"]
code = (error.get("details") or {}).get("error_code")
label = code or error["message"]
```